# Troubleshooting: The Facts Check Out, but Claude's Explanation Still Misses

**Symptom.** You asked Claude to explain a topic. You find no factual errors, yet the response does not meet your needs.

**Where to look.** The AI Fluency framework, from Claude Academy's AI Fluency Framework Foundations course, calls the skill of evaluating AI responses Discernment. Two of its types look beyond the output itself.

## Check 1: the reasoning

Process Discernment assesses how the AI arrived at its output, watching for logical errors, attention gaps, or inappropriate reasoning. The course suggests these questions:

- Does Claude follow logical reasoning in the explanation?
- Are there gaps in its analysis or thinking process?
- Does it make appropriate connections between concepts?

## Check 2: the interaction

Performance Discernment evaluates how the AI behaves within the collaboration process, including whether its communication style is effective for your needs. Ask yourself:

- Was Claude attentive to your specific question, and responsive to feedback and direction?
- Is the terminology used appropriately for the topic?
- How do the tone and style affect the clarity of the explanation?

## Next step

Turn your finding into a clearer request. In the framework, Description is the competency that helps you communicate your intentions clearly, and Discernment is its flip side, telling you whether what came back meets your needs. Because the two form a continuous feedback loop, the gap or style mismatch you identified informs your next message to Claude, and you evaluate the new response in turn.